An agent's state and its task can share one Claude Code plugin settings file. Structured state goes in the YAML frontmatter under keys such as `agent_name`, `task_number`, `pr_number`, `coordinator_session`, `enabled`, `dependencies` and `additional_instructions`. The assignment itself is written in markdown below, under Requirements, Success Criteria and Coordination headings:

```markdown
## Coordination

Depends on:
- Task 3.5: API endpoint definitions
- Task 4.1: Data model design

Report status to coordinator session 'team-leader'.
```

The plugin-dev toolkit's plugin-settings skill presents this layout as its Agent State File template, saved as `.claude/multi-agent-swarm.local.md`.